`anthropic-storage-broker-*` is the role name pattern that a caller must match to assume the transcripts role (`anthropic-efs-${RoleDigest}-transcripts`) on a customer-held Amazon S3 bucket under Claude Platform's Enterprise Frontier Safeguards (EFS). The caller must be an Anthropic role in AWS account `804820989669`, in Anthropic's AWS organization, with no path. Its source identity, the label naming the session's job, must be one of three values. These lines are excerpted from the CloudFormation trust policy's conditions:

```yaml
sts:SourceIdentity: [anthropic-efs-transcripts, anthropic-efs-transcripts-removal, anthropic-efs-transcripts-check]
```

```yaml
ArnLike: {"aws:PrincipalArn": "arn:aws:iam::804820989669:role/anthropic-storage-broker-*"}
ArnNotLike: {"aws:PrincipalArn": "arn:aws:iam::804820989669:role/*/*"}
```